Labeling each customer's Claude API requests with a text value of your own does not by itself keep a safety action away from your organization. A platform that has not created user profiles, the Claude Platform records for individual end customers, sends all of its customers' requests under one organization, and one of those customers can trigger enforcement against all of it. At most, the free-text `metadata.user_id` field separates the requests in that arrangement.